# Design note: restoring working state after compaction in Claude Code

**Problem.** When Claude Code compacts a long conversation, a lot of detail is dropped. We want a short summary of the files in progress to re-enter the context afterwards, using a hook (code that runs at a fixed event in the session).

**Rejected option.** PreCompact and PostCompact fire before and after compaction. PostCompact seems to fit by name, but it is not the way to re-inject context.

**Chosen option.** A SessionStart hook with the `compact` matcher runs right after compaction, and its output does return to the conversation:

```json
{
  "hooks": {
    "SessionStart": [
      {
        "matcher": "compact",
        "hooks": [{ "type": "command", "command": "git status --short" }]
      }
    ]
  }
}
```

**Why plain text is enough.** Exit code 0 means success, and Claude parses standard out when it contains JSON. Plain text is treated differently. Most events ignore it, but SessionStart, UserPromptSubmit and UserPromptExpansion add it to context. The list of uncommitted changes that `git status --short` prints therefore needs no JSON wrapper.

**Keeping setup separate.** SessionStart is also the event that primes the environment at the start of a session. Setup work that should run only on fresh starts belongs in a separate hook that uses the `startup` source.

**Limits.** SessionStart is one of a few events, along with Notification, that ignore blocking and carry on regardless, so this hook cannot act as a gate. Anything it writes to standard error is shown to the user only and does not serve as context for Claude. On Notification, standard error is ignored altogether. The summary must therefore go to standard out.